**Which meeting does "Log this call" refer to?**

Twenty-four hours is the lookback window used when someone asks for a call to be logged without saying which meeting they mean: the most recent completed meeting inside that window becomes the candidate. The user never named that meeting, so it counts as inferred context, and Claude is to check it with the user by title and time before proceeding. Anthropic lists this as "Confirmation before acting on inferred context" in the log-call worked example of crm-autopilot, a skill in its small-business plugin that logs calls to HubSpot.